**The `proxy-injected` placeholder**

`proxy-injected` is the string that both `GH_TOKEN` and `GITHUB_TOKEN` hold in the commands Claude runs in a Claude Code cloud session when you have set neither variable and the GitHub proxy is handling authentication. The proxy substitutes your real credentials on outbound GitHub requests. Calls to `gh api` for attached repositories therefore work without a token of your own, but a script reading `GITHUB_TOKEN` directly gets only the placeholder. To see which case applies, ask Claude to run:

```bash
echo $GH_TOKEN
```